Streaming of command output is not part of the Claude API's bash tool. The exchange happens in discrete steps: Claude replies with `stop_reason: "tool_use"` and a `tool_use` block naming a command, the application runs that command in its own bash session, and the application then sends a new request containing a `tool_result` block. Only at that last step does any output reach Claude, so partial text printed during execution stays unseen until then.